**Q: We get product reviews in all sorts of languages. Do I need a separate vendor for the non-English ones, or can Claude take them?**

Claude can take them. Multilingual support is a Claude Platform feature: Claude works in many languages, and its performance in them is strong relative to English.

So a single Claude-based review pipeline is a reasonable design, with non-English reviews going through alongside the English ones. Read the claim as it stands, though. "Many languages" isn't every language, and "strong relative to English" isn't a promise of identical results. Run a sample of real reviews from each language you receive through your chosen model before you rely on the output.